`ant beta:worker run` is the `ant` CLI command that a production worker runs on a self-hosted Claude Managed Agents server. For anything other than a local experiment, start a separate container for every session and run this command inside it. The launch follows the spawn-script setup used for self-hosted sandboxes, with three changes. The environment key stays out of the container, the work item's secret is passed in its place, and the server address is set to one that the container can reach.